**My understanding is that polls, whiteboard and emoji reactions in the Zoom Meeting SDK are Windows-only. Is that correct, and how do I get at them?**

Correct. The Zoom plugin's Windows Meeting SDK guide, in Anthropic's knowledge-work-plugins repository, lists them among the Windows-only features, together with docs and immersive view. Each is one getter away from `IMeetingService`. Polling is reached through `GetMeetingPollingController()`, the whiteboard through `GetMeetingWhiteboardController()` and emoji reactions through `GetMeetingEmojiReactionController()`. For docs, meaning in-meeting document sharing, call `GetMeetingDocsController()`. Immersive view is available from `GetMeetingImmersiveController()`.